Whom may we serve, how many user profiles do we need, and which organization should the traffic come from? A company bringing Enterprise Frontier Safeguards (EFS) with Claude to its own customers (end customers) faces all three questions. Answers to the first two turn on how each offering is classified, and the third answer holds for either class. A company after zero data retention (ZDR) should instead start by checking end customer eligibility. For EFS, the three questions are settled by the requirements for promptable and non-promptable offerings.